MCP sampling, the Model Context Protocol feature in which a server asks the client to sample an LLM through the `sampling/createMessage` method, is deprecated as of protocol version 2026-07-28. The deprecation is recorded as SEP-2577 and covers both the `CreateMessageRequest` type and its parameter type, `CreateMessageRequestParams`. Deprecated does not mean removed: these definitions remain in the MCP specification for at least twelve months, and the deprecated features registry holds further information.